**`modelSettings` versus top-level `effortLevel`**

A model's `effortLevel` in Claude Code's `modelSettings` key takes precedence over the top-level `effortLevel` in the same settings file. `modelSettings` holds options per model, while the top-level key sits outside any model entry. In the file below, the level for Opus 5.5 is `high`. The rule covers one file; precedence between different settings files is resolved separately.

```json
{
  "effortLevel": "medium",
  "modelSettings": {
    "claude-opus-5-5": {
      "effortLevel": "high"
    }
  }
}
```